**Who controls the dim suggestion text in the VS Code prompt box**

The dim text that suggests a prompt in the chat panel of the Claude Code VS Code extension is reserved for suggestions from Claude. A mod, which is a plugin with its own JavaScript code, can't put its wording there. Its attempt still resolves, but nothing appears on screen and the resolved value has `isShown: false`. Reading that field tells the mod that the user never saw the text it passed to `$.prompt.suggest`.